A wealth management researcher receives two requests about the same group of companies: one colleague asks which looks cheap, another asks which runs the tightest operation. According to the decision framework in the comps-analysis skill, part of the market-researcher plugin in Anthropic's financial-services GitHub repository, these call for different columns, because Claude starts from "What question am I answering?"

For "Which company is undervalued?", the focus is EV/Revenue, EV/EBITDA, P/E and Market Cap, where EV is Enterprise Value. Operational details and growth metrics are skipped.

For "Which company is most efficient?", the focus shifts to Gross Margin, EBITDA Margin, FCF (free cash flow) Margin and Asset Turnover, which is Revenue/Assets. Size metrics and absolute dollar amounts are skipped.

Market Cap therefore belongs in the answer to the first colleague and not the second. The repository says such output is a draft for review by a qualified professional, not investment advice.